**Refreshing a Zoom OAuth token with curl**

To get a new access token for the Zoom MCP (Model Context Protocol) server from a stored refresh token, the partner-built Zoom plugin's OAuth setup guide shows this command:

```bash
curl -X POST https://zoom.us/oauth/token \
  -u "CLIENT_ID:CLIENT_SECRET" \
  -d "grant_type=refresh_token&refresh_token=YOUR_REFRESH_TOKEN"
```

The client credentials travel as basic authentication, the form data carries the grant type and the refresh token, and the POST goes to Zoom's token endpoint, `https://zoom.us/oauth/token`.